CREparser Deal Review ties its numbers to their origin, according to its Claude marketplace listing, which states: "Every figure links to the highlighted passage or spreadsheet cells it came from." The connector reviews commercial real estate documents such as rent rolls, T12 operating statements, offering memoranda, loan agreements and leases, and the listing calls its output "cited reviews".